The Electron app in the Zoom plugin's authentication pattern for the Meeting SDK follows four steps in a fixed order:

1. Initialize the SDK.
2. Send the SDK JWT (JSON Web Token) to the auth module.
3. Wait for the auth callback to report success.
4. Continue to meeting join or start.

The Zoom plugin that documents this sequence is partner-built and part of Anthropic's knowledge-work-plugins GitHub repository.